A colleague reviewing Kenji's valuation of a chemicals producer asks which inputs sit behind the estimate of what its future cash is worth today. Kenji needs a compact way to state them. The DCF Analysis part of the initiating-coverage skill's report template, found in the equity-research plugin of Anthropic's anthropics/financial-services GitHub repository, begins with that list. DCF stands for discounted cash flow, and the template gives the method a 50% weight in the price target.

Four key assumptions appear: revenue growth over 2025-2029 as a CAGR (compound annual growth rate), the terminal growth rate applied beyond the forecast years, WACC (weighted average cost of capital), and the EBITDA margin in the terminal year.

```
Revenue Growth (2025-2029):         XX% CAGR
Terminal Growth Rate:               X.X%
WACC:                               X.X%
Terminal Year EBITDA Margin:        XX%
```